Tuesday's catch-limit digest never reached the members of a fishing cooperative. The developer waited an hour, assuming that the platform would try the daily 6 a.m. job again after hitting a rate limit, but nothing happened until Wednesday morning.

That is the defined behavior of scheduled deployments in Claude Managed Agents (beta, `managed-agents-2026-04-01`), which create an agent session at each cron firing. A rate-limited trigger is recorded immediately as a deployment run, the record of one trigger attempt, with the error type `session_rate_limited_error`. There is no retry, and the schedule simply tries again at its next occurrence. Rate limits on API calls inside a session are a separate matter, handled by the session itself.

The Python SDK can confirm the cause:

```python
for run in client.beta.deployment_runs.list(deployment_id=deployment.id, has_error=True):
    print(run.created_at, run.error.type, run.error.message)
```

To produce the missing digest sooner, `client.beta.deployments.run(deployment.id)` starts a session on demand.